`MaxRetries` counts retries, not total attempts. In the Anthropic C# SDK, the default behavior for retryable errors, such as a 429 Too Many Requests response from the Claude API, is up to two retries. Added to the first try, that makes three attempts in all. Assigning a number to the property on `AnthropicClient` sets a custom retry count, and the client below allows three retries:

```csharp
using Anthropic;

AnthropicClient client = new() { MaxRetries = 3 };
```